**Q: Our `00451` shows up as `451` in one export. I suspect the spreadsheet did that rather than whoever keyed it in. Correct?**

Your suspicion fits the pattern. The data-consolidate skill in Anthropic's Claude for Manufacturing plugin calls this Class 3, leading-zero loss: a system exports to CSV and a spreadsheet strips the zeros on open. It is an extremely common tooling artifact, not a data entry problem. Detection happens at rung 4 of the normalization ladder, the skill's ordered key clean-up steps, which tests whether a zero-padded variant of the short key exists on the other side of the join. The skill does not pad blindly, and it claims the class only when the padded partner is actually present. The proposed fix restores the padding to the source-of-truth width and reports the width used.